**My check of the Claude Desktop preinstall shows a folder, not a file, with the wrong owner. What now?**

The answer depends on which folder it is. If `/usr/libexec/claude-desktop-ssh` itself or a folder inside it has a wrong owner or mode, note the versions that it holds, delete the folder as root, and install each of those versions again. This is the folder from which Claude Desktop runs the preinstalled remote server and Claude Code on Linux SSH hosts. Repeat the check of owners, modes and checksums afterward.

A folder above it (`/`, `/usr` or `/usr/libexec`) is a more serious case. If root doesn't own that folder, or another account can write to it, treat the host as compromised.